Developers who write TypeScript or JavaScript in Claude Code and want language server capabilities can get them from a plugin in the Claude plugin marketplace on claude.com. A language server here means a background process that supplies real-time code analysis. The plugin that adds it is named TypeScript LSP, and the marketplace tagline for it reads "TypeScript/JavaScript language server for enhanced code intelligence."